# How to Author a Practice-Area Guide with /legal-clinic:build-guide

These steps are for the supervising attorney of a law school clinic that uses the legal-clinic plugin from Anthropic's claude-for-legal repository. The result is a guide that configures how the plugin's student-facing skills behave for one practice area.

**1. Confirm your role.** The skill first reads the Role under `## Who's using this` in `~/.claude/plugins/config/claude-for-legal/legal-clinic/CLAUDE.md`. If the role is anything other than "Supervising attorney," it stops. Supervisors set the role through `/legal-clinic:cold-start-interview`. Students are told to onboard with `/legal-clinic:ramp` or to ask their supervisor to author a guide.

**2. Start the skill.**

```
/legal-clinic:build-guide
```

**3. Answer the interview.** Six topics come up in this sequence:

1. Practice area
2. Intake questions
3. Pedagogy posture, which sets how much the skills do and how much the student does (assist, guide or teach)
4. Review gates
5. Cross-plugin checks
6. Local rules

**4. Find the file.** The skill saves the guide at this path and creates the `guides/` directory if it is missing:

```
~/.claude/plugins/config/claude-for-legal/legal-clinic/guides/<practice-area>.md
```

Because the file is plain markdown, you can open it and edit it by hand at any time, which is the route for quick changes.

**5. Consider the test run.** Once the guide is written, the skill offers to run `/legal-clinic:draft` under the posture you configured. The point of the test is that you see what a student sees.